A developer building a national-parks trip planner is asked by a co-founder whether they can pick the location where Claude processes requests, and what choosing the United States would add to the bill.

Claude Platform introduced data residency controls on February 5, 2026 for this choice. The `inference_geo` parameter specifies where model inference runs, meaning where the model does the computation that produces a response.

The price condition depends on the model's release date. US-only inference was offered at 1.1x pricing for models released after February 1, 2026. Claude Opus 4.6 (launched February 5, 2026) and Claude Sonnet 4.6 (launched February 17, 2026) both came out after that cutoff. At 1.1x, usage that would otherwise cost the trip planner $200 would cost $220 with US-only inference.